**Picking a naming rule for MCP servers**

*I'm writing our team's convention for MCP connector server names. Candidates include `billing_tools`, `docs-search`, and `team.wiki`. Which are safe on Claude Opus 5.6?*

The first two fit the safe pattern: short, and made only of ASCII letters, digits, hyphens, and underscores. Names like that need no change on Claude Opus 5.6.

`team.wiki` contains a period, which puts it outside the pattern. That doesn't prove it fails, but it has to be tested, as does any long name or one with other characters. Claude Opus 5.6 returns a 400 error for some server names that Claude Opus 5.5 accepts, and if the API rejects one of yours, rename the server.